Members of a Claude Enterprise organization share their own plugins, and take those shares back, in claude.ai; the Plugins API can only read who a plugin is shared with. To follow these changes, check the Compliance API Activity Feed. A newly given share is logged there as `role_assignment_granted`, while a withdrawn share is logged as `role_assignment_revoked`.